Deciding when to call a tool, how to manage context and how to recover from an error are jobs that an agent's control logic has to handle. Anthropic assigns them to a built-in orchestration harness that runs on Anthropic's infrastructure, leaving the developer to specify the agent's tasks, tools and guardrails. This division of responsibility is how Claude Managed Agents, Anthropic's suite of APIs for cloud-hosted agents, operates.